A team that wants to measure its use of several Claude Code sessions at once can count, from the OpenTelemetry export, how many sessions each engineer runs concurrently while review quality holds, and can track how much of the day goes to steering instead of waiting. Those are the leading indicators for parallel sessions. Weekly merged changes per engineer, viewed next to the rework rate that the PR (pull request) history shows, is the lagging indicator.